**What's the beta header for Claude thinking between tool calls? Do I send it for every model?**

The header value is `interleaved-thinking-2025-05-14`, and the feature it relates to is called interleaved thinking. You don't need it for every model. It is required on the Messages API for Claude Haiku 4.5 and Claude Opus 4.5, and those two are the only models listed as needing it. For them the header must be paired with extended thinking, which is deprecated.

Models such as Claude Opus 5.5, Claude Sonnet 5 and Claude Haiku 5.5 have interleaved thinking available on the Claude API's Messages API with no beta requirement. There it is part of adaptive thinking and on by default.